A generic error on joining or starting a meeting from an iOS app can be narrowed down by asking whether the signature has expired or carries the wrong role, whether the meeting number and passcode map to each other correctly, and whether a host flow holds a valid `ZAK`. These questions come from the Meeting SDK iOS troubleshooting guide, "iOS Common Issues", in the Zoom plugin for Claude that sits under partner-built in Anthropic's knowledge-work-plugins repository.